Nadia is debugging a multi-agent pipeline at an agricultural research lab. She inspects the definition of the agent behind one thread, expects to find the list of all team members there, and finds none.

That absence is by design in the beta Managed Agents Sessions API on the Claude platform. A `BetaManagedAgentsSessionThreadAgent` is the resolved `agent` definition for a single `session_thread`. It is a snapshot of the agent at thread creation time, and the multiagent roster is not repeated on it. The roster is read from `Session.agent`.

So Nadia retrieves the session and reads its `agent`:

```
GET /v1/sessions/{session_id}
```

The two snapshots are tied to different moments. The thread's agent reflects thread creation time, while the session's agent, `BetaManagedAgentsSessionAgent`, reflects session creation time.